**Did the company's switch reach this laptop?**

A help-desk technician named Yusuf gets a ticket: the organization changed its Remote Control setting for Claude Code, and one developer's laptop seems not to have noticed. Yusuf has been comparing behavior between machines to guess whether the change arrived.

Claude Code can report this directly. On the laptop in question, he runs:

```bash
claude doctor
```

The output includes an `Organization policy` line, which says where Claude Code loaded the policy from or why it didn't load. This check requires Claude Code v2.1.261 or later.

If the developer already has a session open, `/status` offers a second route, with a limit: it shows the same `Organization policy` line when the policy didn't load. To see where a successfully loaded policy came from, Yusuf uses `claude doctor`.